Support lead Dario posts bug reports in his company's Slack workspace. They usually wait there until a developer notices, copies the details elsewhere, and finds time to start on a fix.

Claude Code can take such tasks straight from team chat. Dario mentions `@Claude` in Slack along with the bug report and gets a pull request back. His message could look like this:

```
@Claude the export button does nothing when the report is empty
```

Routing tasks from Slack in this way is available on Team and Enterprise plans, so the first thing for Dario to check is that his company is on one of those two plans.